**Q: Am I right that the dcf-model skill in Anthropic's financial-services repository is the one for an intrinsic value request, and that it will use my own numbers along with any connected data servers?**

Yes on both counts. The skill's description names three situations for using it: a user needs to value a company with Discounted Cash Flow (DCF) methodology, a user requests intrinsic value analysis, or a user asks for detailed financial modeling that includes growth projections and terminal value calculations. For data sourcing, the default in `dcf-model` is to draw on all of the information that the user supplies and on the MCP (Model Context Protocol) servers that are available.